**Timeline: a baseline run in the single-agent-loop-kit**

The skill in Anthropic's single-agent-loop-kit repository begins a move from subagents to one agent loop by scoring the unchanged system. The run follows a fixed order.

**Before any spending.** Claude asks the person first. The opening request concerns the probe, a small trial on two tasks: Claude names the eval, names the two tasks, and waits for a yes to those few conversations.

**The probe.** This trial surfaces problems that a full run would otherwise discover twenty tasks in. It confirms three things: a working credential, a network or sandbox that lets the app reach the model, and a model that accepts the app's requests. An error halts the sequence. Claude resolves it with the person and does not experiment with other models or request shapes on its own.

**Pinning the model.** The exact model id goes into `PLAN.md`, the kit's plan file, and every variant uses it. Comparing results across two models would measure the models rather than the change.

**The run itself.** The unchanged system runs as the variant `baseline`, with two or three reps per task, since a single rep cannot reveal how far the score moves by chance. Beside the results Claude keeps a record of the model, commit, arguments, and start and end time, because results folders outlive the session that made them.

**Writing it down.** `PLAN.md` receives tasks complete; latency, tokens and model calls per task; the noise band, meaning how far the score moved between reps; and the tokens used next to the estimate given earlier.

**Every later run.** Estimates now come from the baseline, which covers every task and is far closer than the probe:

```bash
estimate.py <flow dir> baseline --reps <r>
```